Cox Communications runs employee AI ideas through a funnel, according to Eric Pace, the company's Head of AI. Asked by Anthropic in a June 25, 2026 Q&A how the work avoids fragmenting into disconnected projects, Pace described Cox as "a company of 15,000 colleagues full of ideas." Those colleagues have latitude to build, he said, but only inside the construct that the company provides, where it can gate the use cases.